A nightly cleanup job at a solar-installer CRM keeps trying to remove the record of a Google Cloud bucket that was disconnected from its last workspace a month ago. The author assumed that the delete would eventually succeed.

It won't. The record is an External Storage, which Anthropic keeps for a bucket used for customer-owned storage in Enterprise Frontier Safeguards (beta) on Claude Platform. The Admin API deletes one only if no workspace has ever used it. Otherwise the delete fails with `error.details.error_code` set to `external_storage_in_use`. Detaching doesn't undo that history: the status remains `active` or `draining` even after the last detach, whereas a deletable record is `pending_configuration` or `available`.

The job should stop retrying when it sees this code, and the team should contact its Anthropic account team.